**`status` on a first result without async behavior**

`status` has uses beyond async tools in the Claude API. For any tool that your application runs, the first `tool_result` may carry `status: "completed"` (the call ended) or `status: "failed"` (it ended with an error). Such a call is over immediately and doesn't require the wait tool (`wait_20261101`) in `tools`. That requirement applies to requests whose `messages` contain a running result or a late result. A block with `status` must leave out `is_error`.